**Machine was off for four days. Agent view row says `ended while the background service was off`. How do I get it back?**

Claude Code's agent view (`claude agents`, in research preview) shows that text, with the state stopped, for a background session that was running at shutdown, wasn't waiting on your input, and last made progress more than 48 hours ago. You have three ways to resume its saved conversation. Press `Enter` on the row, then press `Enter` a second time when the footer offers to `resume this session`. Alternatively, reply to the session. From your shell, you can attach using the session's ID:

```bash
claude attach <id>
```